An ECS task at a concert-ticketing company can already fetch an AWS-signed identity token, yet nothing in the company's Anthropic organization has been told to trust it. The developer is unsure where that trust gets declared.

It is set up on the Workload identity page of the Claude Console, at `platform.claude.com/keys/workload-identity`. Click **Connect workload** and select the **AWS** tile. The wizard then covers the three resources that Workload Identity Federation needs: it registers the federation issuer (the account's STS issuer URL), creates a service account, and creates a federation rule that matches the token's audience and role ARN and targets that service account.

A team that prefers scripts can send the same values to the Admin API. The developer needs permission to create all three kinds of resource in the organization.